**The reach of an OpenShell policy in Claude Managed Agents**

In a self-hosted Claude Managed Agents environment, the agent loop runs on Anthropic's servers and the agent's tool calls run in a sandbox that the operator hosts. The NVIDIA OpenShell quickstart in anthropics/claude-quickstarts confines that sandbox with a file named `policy.yaml`. How the file is matched, and what lies outside it, determines how much it protects.

Matching of programs follows the process tree. An OpenShell network rule applies to a named program or to any process that has it as a parent, so allowing `/usr/local/bin/ant` to reach a host also allows the agent's shell to reach it. The quickstart advises one rule per host, each naming the narrowest `binaries` and the narrowest `access` or `rules` that still work.

Matching of requests uses method and path, and credentials play no part. For this reason the policy's routes carry `SESSION_ID` and `ENVIRONMENT_ID` placeholders, which the script `on-work.sh` fills in for each session. They should stay in the file. A wildcard in their place would open the same routes on any other session for which the sandbox held a credential.

Some tools never meet the policy at all. `web_fetch`, `web_search` and MCP servers run on Anthropic's side without passing through the sandbox, so `policy.yaml` does not govern them. The quickstart's agent file switches off the two web tools on that account.

Resource limits are handled separately, and the quickstart sets none. Flags reach `openshell sandbox create` through an environment variable:

```sh
SANDBOX_CREATE_ARGS="--cpu 2 --memory 4Gi" ./start.sh
```

Rootless Docker without cgroup delegation accepts both flags and enforces neither of them.